**Judge cost as its own entry**

Judge cost is what an eval spends on an LLM judge, a model that scores the outputs of the Claude application under test. It belongs in a separate record from the cost of the variant being evaluated, for example in the fields `judge_model` and `judge_usage`. Kept apart in this way, the grading spend cannot hide a cost difference between variants or make that difference look smaller than it is.